**Claude Code dynamic workflows**

Dynamic workflows are a Claude Code feature for Claude Enterprise plans. They let Claude carry a large engineering task from start to finish in a single Claude Code session; migrations, audits and codebase-wide bug hunts are typical examples. On June 8, 2026, they become available and turn on by default for the entire Enterprise organization. A single run can last for hours and use more tokens than a typical session, so admins should settle who has access before that date.